`ending_date` is an optional query parameter of Get Activity Summaries (`GET /v1/organizations/analytics/summaries`), the Claude API's beta endpoint for Claude Enterprise organizations holding a `read:analytics` key. It is a UTC date in YYYY-MM-DD format that closes the range exclusively, and it can be at most today. If it is left out, it defaults to the most recent available day + 1, which makes the final entry cover the most recent available day. The request below ends with the entry for September 7.

```bash
curl -G https://api.anthropic.com/v1/organizations/analytics/summaries \
    -H "Authorization: Bearer $ANTHROPIC_API_KEY" \
    -d 'starting_date=2026-09-01' \
    -d 'ending_date=2026-09-08'
```